# How to reset MCP logins and credentials in Claude Code

Claude Code keeps two separate things for a Model Context Protocol (MCP) server that uses OAuth: the tokens from your login and, for servers with pre-configured credentials, the client secret of the app you registered. Each has its own reset procedure.

## Sign out of a server

1. Run `/mcp` and select the server.
2. Choose **Clear authentication**. The server's stored tokens are deleted, and Claude Code also requests their revocation if the authorization server supports it.
3. If the service shows a list of apps connected to your account, take Claude Code off that list as well.

## Sign out of a claude.ai connector

A connector that comes from claude.ai is handled on the web. Disconnect it at claude.ai/customize/connectors.

## Sign back in to a server

Open `/mcp`, pick the OAuth server, and start the sign-in from its menu.

## Add or replace the client secret

Signing in again cannot change the secret. Both `/mcp` and `claude mcp login` use whatever secret is stored; they show no prompt and ignore the `MCP_CLIENT_SECRET` environment variable. A secret can be set only when the server is added, so remove the server and add it back with `--client-secret`, keeping the same `--scope` as the original:

```bash
claude mcp remove my-server
claude mcp add --transport http \
  --client-id your-client-id --client-secret --callback-port 8080 \
  my-server https://mcp.example.com/mcp
```

## Confirm the result

`claude mcp get my-server` lets you verify that the server has OAuth credentials configured.